An outside lawyer seconded to a client has confirmed what the state statute says about directors acting without a meeting. An older colleague reminds him that the company's own governing documents may say something different.

The `/written-consent` skill, part of the corporate-legal plugin in Anthropic's claude-for-legal repository, includes this among the questions in its Step 4, which confirms the consent rules for the state of incorporation. It has Claude check whether the company's charter or bylaws override any default state-law rule on written consents. The skill gives three examples of such overrides: a higher signature threshold, a different notice window, or a restriction on which actions can be taken by consent. This research belongs before drafting, and Claude is to cite any charter or bylaw provisions relied on together with the controlling statute section.